**Same agent, two different account fields in the usage report**

*In the legacy Usage and Cost API's usage report, some sessions of one agent carry a member ID and others don't. What decides it?*

How the session was started decides it, not which agent ran. For Claude Managed Agents (beta), group the report by one of two fields:

- **`account_id`** is the member who started the session. It covers sessions started in the Claude Console or with a personal key scoped to a single workspace.
- **`service_account_id`** is an Anthropic-managed service account, with an ID like `svac_...`. It covers sessions started with a workspace key or by a deployment.

For that second group, both `api_key_id` and `account_id` are `null`, which explains your sessions with no member ID.